**Q:** Finance wants spend split two ways: per project, and per value of our `department` tag. How do I ask the Usage and Cost Analytics API for each?

**A:** Both splits are `group_by[]` values, part of the beta for reports by project and project tag (beta header `analytics-usage-cost-2026-08-24`). The first line gives one row for each project, and the second gives one row for each value of the `department` tag:

```
group_by[]=claude_project_id
group_by[]=tags.claude_project[department]
```

Only the key inside the brackets is yours to change. `claude_project` is fixed text, so don't swap in a project's name or ID. The usage and cost endpoints both accept these forms. Grouping this way brings limits on the date range and the number of tags, and a request that breaks one returns a `400` error.